For deploying an app and setting it up, one hosting plugin in the Claude marketplace lists these tools: `add_sqlite_database`, `add_volume`, `connect_repo`, `create_source_upload`, `detect_source`, `deploy_source` and `deploy_app`. That set of seven belongs to Nimbus Land, the plugin that lets Claude put a project online on servers in Canada.